`claude_code_self_hosted_runner_session_queue_wait_seconds` is a Prometheus histogram from the Claude Code self-hosted runner, the process that executes cloud sessions on your hosts. It records the seconds each session waited in the environment's queue before a poll assigned it to the runner. Use it for queue-time alerting when you run no orchestrator, the optional process that starts runners as sessions queue. Sessions that are still waiting aren't sampled. It requires v2.1.346 or later, and self-hosted environments are in public beta on Team and Enterprise plans.